Because Anthropic designed the shell tool's schema, a developer building a build-failure assistant for a game studio assumes Anthropic will also execute the commands. The assistant gets back a requested command and no output.

Who wrote the schema does not decide who runs the tool. On the Claude API, a client tool is any tool that the developer's code runs and that produces a `tool_use` block. That covers user-defined tools, such as the studio's own log reader, and also Anthropic-schema client tools such as the Bash tool. For each `tool_use` block, the studio's code executes the call and answers with a `tool_result` block.

Server tools are the other category. Web search and web fetch are run by the API, appear as `server_tool_use` blocks with `srvtoolu_` IDs, and need no `tool_result` from the developer.